`claude --cloud` starts a Claude Code cloud session, and it works with repositories on a GitHub Enterprise Server (GHES) instance after an Owner has connected that instance one time. The web interface at claude.ai/code is the other way to start such a session.

```bash
claude --cloud
```

That single connection also lets developers get automated code reviews, and no per-repository configuration is needed. GHES support applies to Team and Enterprise plans.